# Event Handlers Across the Life of a Zoom Meeting SDK Web App

Event handlers appear at the beginning, middle and end of a Zoom Meeting SDK Web integration, and the preflight runbook in the partner-built Zoom plugin for Claude addresses them at each point.

At the beginning, handlers are registered together with SDK initialization, which is the first of four lifecycle stages in the runbook. The second stage authenticates the SDK session or token. In the third, the app joins or starts the meeting or webinar with role-appropriate credentials. The fourth is the handling of in-meeting events and of network and media state updates.

During the meeting, the runbook asks for three habits. Changes in meeting or session state should be correlated with the identity and role of the participant. Reconnect and waiting-room transitions should be handled explicitly. Callback, promise and event handlers should be idempotent, meaning that running one again has no further effect; the stated purpose is to avoid duplicate actions.

At the end comes cleanup. The app should leave the meeting and release SDK resources cleanly, and it should remove its listeners and subscriptions when the component or the app is torn down. The same check looks ahead to upgrades: quarterly version enforcement windows should be re-checked before release updates.

The runbook's decision tree names the symptom of mismanaged listeners as "Random event behavior" and traces it to listeners that were attached multiple times or detached too early. The first cause concerns how often registration happens, and the second concerns when removal happens, which the cleanup check places at teardown.